**How to start an MCP Interest Group under SEP-1302**

An Interest Group (IG) is a Model Context Protocol (MCP) sub-community for discussing problems around one topic. These steps follow SEP-1302, an MCP governance proposal created on 2025-08-05. That proposal is kept as a historical record, so changes made after it was finalized are not reflected in these steps.

1. **Decide who leads.** Name one or more Facilitators. A Facilitator holds an informal role and shepherds the group or speaks for it. You may also name a Maintainer, who officially represents the MCP steering group, but not every group is required to have one.
2. **Fill out the creation template** in the #wg-ig-group-creation Discord channel. It has five items: the facilitator(s), the optional maintainer(s), any potential overlap with other IGs, how your IG differentiates itself from the related ones, and the first topic you want to discuss.
3. **Wait for review.** A community moderator looks over the request and calls for a vote in #community-moderators, which is a private Discord channel.
4. **Allow 72 hours.** A majority positive vote by members over that period approves creation of the group.
5. **Treat approval as revocable.** The decision can be reversed at any time, for example after more input comes in, and core and lead maintainers can veto.
6. **Keep the group active.** Facilitators and Maintainers are responsible for organizing the IG so that it meets expectations. The bar is at least one substantive thread or conversation each month, and/or a live meeting attended by 3 or more unaffiliated individuals.